**Q: Fields in the Plant context block of Claude for Manufacturing?**

The template in the plugin's `config-profile.md` shows profile version 2 and lists fourteen fields: Profile version, Configured, Company, Sites, Connectors live, Connectors not live, Export folder, Export refresh, Standards certified to, Templates on file, Templates missing, Report depth, Rates and Gaps open. Each is a bold label in a bulleted list under the heading. The first lines of the template's example plant look like this:

```markdown
## Plant context

- **Profile version:** 2
- **Configured:** 2026-09-08
- **Company:** Example Manufacturing
- **Sites:** Fairview (default) - Brantford
- **Connectors live:** Microsoft 365, Oracle NetSuite
```

Skills read the block by heading match, so the field names can't be changed per plant.